Two experiments break a greeting-card writer that runs on Claude Opus 4.5 (`claude-opus-4-5-20251101`). The app starts each card for the model with a final `assistant` message, which the Claude API calls a prefill. One teammate changes that text to `"Dear "`. Another asks for schema-shaped JSON in the same request. Both get a 400 error.

On Claude 4.5 and earlier models, each change hits a prefill limit. A prefill can't end with whitespace, so the trailing space has to go:

```python
{"role": "assistant", "content": "Dear"}
```

A prefill also can't share a request with `output_config.format`, the setting for structured outputs, so the second teammate must drop one of the two. The `message` in each 400 error says what caused it.

Claude Opus 4.5 is deprecated on Anthropic-operated platforms, and its recommended replacement doesn't accept a prefill.